Users notice when input that was once accepted is rejected, or when an error type changes, so changes like these need a changelog note even if they are bug fixes. They should not be given a hidden commit type. The hidden types are `test` and `ci`, and an entry using either makes CI fail the pull request. Nine types are allowed for entries by the anthropic-sdk-typescript `CLAUDE.md`: `feat`, `fix`, `perf`, `revert`, `chore`, `docs`, `style`, `refactor` and `build`.